A solo in-house lawyer at a furniture maker returns from leave to find nine confidentiality agreements waiting, and she wants to know which ones need her close attention. The `/triage-nda` command in Anthropic's Legal Productivity Plugin, kept in the anthropics/knowledge-work-plugins GitHub repository, rapidly pre-screens an incoming NDA (non-disclosure agreement) against standard criteria. She runs it and then pastes or uploads an agreement:

```
/triage-nda
```

Each NDA gets one of three classifications. GREEN means standard approval, so it can be routed for signature. YELLOW means counsel should review specific issues. RED means there are significant issues and the agreement needs full counsel review. The colors let her sort the nine by the amount of work each requires. The plugin assists with legal workflows but does not provide legal advice, and licensed attorneys should review its analysis before it is relied on.